A QA engineer tests an agent by running tasks one at a time and pasting the answers into a spreadsheet. Anthropic's article "Don't let infrastructure slow down your agent build" says that approach fails at scale, and that runs stop being comparable because each is done slightly differently. The alternative is an evaluation harness, which runs test cases against the agent and scores the results. It loads each test case and starts a trial on the agent runtime, where the agent runs. When the agent finishes, the harness runs the graders and writes the results to the observability platform, which stores transcripts. During an eval the agent's changes go to a log instead of real systems, and the graders check that log. All of this should be possible with one command.